**Checking Canopy's workflows from start to finish**

To check that sprint planning works, a tester creates 5 issues, drags 3 of them from the backlog into a sprint, clicks "Start Sprint", moves issues across the board to Done and clicks "Complete Sprint". To check the first-time experience, the tester opens a fresh app, creates a project and adds a first issue with "Create issue" or the C key. These are the second and first of the numbered, sample-project scenarios in the final integration test for Canopy, a JIRA-like app. They are written in `prompts/canopy/BUILD_PLAN.md` in Anthropic's archived `riv2025-long-horizon-coding-agent-demo` repository.